Tenants who use a property-maintenance agent see only a spinner while Claude works. The product manager asks for two things: notes between the agent's tool calls, and a view of what Claude is working on while it thinks.

Both come from the `display` field inside `thinking` on the Claude API, and each value needs its own beta:

- `"updates"` gives progress updates and needs `thinking-display-updates-2026-08-18`.
- `"titles"` gives thinking titles and needs `thinking-display-titles-2026-12-01`.

The developer sends the beta that matches the chosen value. A request with `"updates"` and no beta fails with a 400 error about the `display` value. There are limits to plan for. Progress updates appear on the models that write them. Thinking titles come only on streaming requests, and some thinking blocks get no title.